**Meeting minutes: Claude API access for an internal two-day hackathon**

*Attendees: Lena (organization admin), Omar (organization developer), Fatima (organizer).*

**1. Does everyone need a key?** Lena noted that Claude Platform offers authentication methods that involve no key. Keys fit tools that require one and servers where no identity provider is available. Participants whose tools ask for a key need a Developer API key, the kind that calls Claude. An Admin API key manages the organization, and no project needs that.

**2. Participants with the organization user role.** Lena will give them the Workspace Developer role in the hackathon workspace. That role, like Workspace Limited Developer and Workspace Admin, permits personal keys scoped to the workspace and legacy workspace keys in it. Instructions to circulate: on the Claude Console's API keys page, click **Create key**, click **Somewhere else** if other ways to connect appear first, and set **Scope** to the hackathon workspace.

**3. Organization developers.** Omar can create a personal key scoped to the organization, or one scoped to a workspace he is a member of. In the default workspace, which has no member list, organization developers and admins can create personal keys and workspace keys.

**4. Keeping keys out of the default workspace.** Lena will turn off **Allow creating new API keys in default workspace** on the Security page (`platform.claude.com/settings/security`). It governs only keys scoped to the default workspace. **Allow creating new API keys** stays on, since it controls the whole organization.

**5. Expiration.** The presets are 3 hours, 1 day, 7 days and 30 days, alongside a custom date and time and **Never**, all subject to any maximum expiration policy. No preset matches two days, so participants will enter a custom date just after the event. Fatima will remind them that the expiration can't be edited once the key exists.